**Four kinds of additions in one package**

Devon builds a support-triage agent with the Claude Agent SDK and has four wishes on a sticky note. He wants Claude to know how to write a refund summary, to hand billing questions to a specialist helper, to run some code of his whenever a tool is used, and to reach the company's ticket system. He assumes that he needs four separate packages.

One plugin can carry all four. A plugin loaded through the Agent SDK can include:

- **Skills**, which are capabilities that Claude invokes autonomously when they are relevant (the refund summary).
- **Agents**, which are specialized subagents for specific tasks (the billing helper).
- **Hooks**, which are event handlers that respond to tool use and other events.
- **MCP servers**, which integrate external tools through the Model Context Protocol (the ticket system).

Devon loads the package by listing its local directory in the `plugins` option with `type` set to `"local"`.